A pharmacist at a hospital outpatient clinic keeps two browser tabs open all day: one for Medicare rules on services given in the clinic, another for drug plan formularies. She wants Claude to take over both lookups.

The CMS Coverage connector can handle the first job but not the second. It gives Claude access to the CMS Medicare Coverage Database, where Claude can search and retrieve National Coverage Determinations (NCDs), Local Coverage Determinations (LCDs), billing articles and coverage policy updates for Medicare Part B services. Part B is the limit of its scope. Medicare Part D prescription drug formularies are not included, and neither is Part A inpatient hospital coverage. She can bring her Part B questions to Claude through the connector, but her formulary tab has to stay open.